**We locked our Claude Tag credential down to specific hosts, paths and HTTP methods. That means Claude can't see records from other teams' projects, right?**

Not by itself. In Claude Tag, the host, path, and method restrictions on a credential decide which API endpoints Claude is able to call. They have no say over which records those endpoints send back. If an allowed endpoint returns data from every project the connected account can access, Claude gets that data. To limit the records, narrow the account inside the tool, for instance by adding the service account to only the projects it needs. Keep the endpoint restrictions as a second layer on top of that account-level scoping, never as a replacement for it.